Onboarding and offboarding staff in a Claude Enterprise (claude.ai) organization can be automated: send an invite when someone joins, withdraw it if plans change, adjust a role later, and remove the member on departure. Listing members and finding one by email address are possible too. All Claude Enterprise organizations received these abilities in beta on July 14, 2026, with no beta header needed for member or invite calls. They belong to user management in the Admin API.